A workload that needs to run in the US pays 1.1x pricing on its input and output tokens on the Claude Platform, through the option called US-only inference. A saving of 50% comes from a different option on the same platform, batch processing, which Anthropic describes as processing large volumes of requests asynchronously at reduced cost.